The Zoom OAuth scope `phone:read:admin`, a permission described as "View all users' phone information", includes APIs for phone numbers and carriers. The Classic OAuth Scopes reference in the partner-built Zoom plugin, held in Anthropic's knowledge-work-plugins GitHub repository, lists examples such as List phone numbers, Get a phone number, List ported numbers, Get ported numbers details, List peering phone numbers, List carrier peering phone numbers, List BYOC SIP trunks and List SIP groups.